Lena's logging wrapper treats streamed Claude replies differently from complete ones by checking the object's class. Since her team moved from `0.x` to version 1 of the Anthropic Python SDK, streamed replies fall into the wrong branch. The line at fault is `if isinstance(obj, Stream):`.

`client.messages.stream()` yields `MessageStream` objects (`AsyncMessageStream` on the async side). These stopped inheriting from `Stream` / `AsyncStream` many releases ago, and only a compatibility shim kept `isinstance()` checks passing, with a `DeprecationWarning`. Version 1 removed the shim, so `isinstance(stream, anthropic.Stream)` now returns `False` for message streams. Lena checks the concrete class instead:

```python
from anthropic.lib.streaming import MessageStream

if isinstance(obj, MessageStream):
    ...
```

`Stream` is still the right class in one case: when the object is a raw stream from `create(stream=True)`.